**`slack_channel_set_up_settings_refused` covers two kinds of refusal**

`slack_channel_set_up_settings_refused` is the `error_code` that the Claude Tag API returns when a request that also set a Slack channel up is refused over its reply mode or over a restricted runner pool, a self-hosted pool that only some members may use. Requests with no setup report differently. A reply mode refusal is then a `400` with no `error_code`, and a restricted pool refusal is a `400` with `runner_pool_restricted`. The API is in beta and limited to Claude Enterprise organizations.